**Who does what when an app uses App Attest**

With App Attest, an iOS or macOS app talks to the Claude API straight from the device. It carries no API key, and the developer runs no proxy. Four parties share the work.

| Party | Responsibility |
|---|---|
| Apple's App Attest service | Gives each installation the means to prove that it is a genuine, unmodified build of the registered app. |
| Anthropic | Provides a challenge, then issues the device a short-lived access token that bills usage to the developer's workspace. |
| Claude for Foundation Models (Swift package) | Runs the exchange on first use and fetches replacement tokens. |
| The app's developer | Supplies the client ID and writes any per-user logic. |

**The package's share.** The first time the app uses Claude on a device, the package requests the challenge, attests the device with Apple's `DCAppAttestService`, and trades the verified attestation for a token. Tokens last 1 hour, and the package asks for new ones as they expire. The developer writes no attestation code.

**The developer's share.** Registering the app in the Claude Console creates an app integration, which has a client ID beginning with `clid_`. The app passes it to the package:

```swift
.appAttest(clientID: "clid_...")
```

The package is at github.com/anthropics/ClaudeForFoundationModels. It is in beta, needs the OS 27 betas, and might change its APIs during the beta.

**What no outside party covers.** A token is scoped to the workspace and permits two operations, sending messages and counting tokens. It holds no end-user identity, because attestation establishes which app is calling and not who is holding the phone. A rule such as "each subscriber gets 20 summaries a day" has to be handled in the app.